A publisher's analytics bot tallies readership across hundreds of articles, one slow tool call at a time. One division deploys on Claude Models on Google Cloud (Anthropic managed), another on Microsoft Foundry (hosted on Anthropic), and both want the same faster design and model.

Programmatic tool calling lets Claude loop over the readership tool from code in a code execution container. It needs code execution tool version `code_execution_20260120` or later. Both platforms support the same models through the Messages API:

- Claude Fable 5.2, Fable 5.1 and Fable 5
- Claude Mythos 5.2, Mythos 5.1 and Mythos 5
- Claude Opus 5.6, Opus 5.5, Opus 5, Opus 4.8, Opus 4.7, Opus 4.6 and Opus 4.5
- Claude Sonnet 5.6, Sonnet 5.5, Sonnet 5 and Sonnet 4.6
- Claude Haiku 5.5

Any model above works for both divisions. Claude Mythos Preview is not listed on either platform.